A help-desk bot built on Claude's Messages API needs to treat two failures differently: brief throttling deserves a retry, while an exhausted monthly allowance should page the on-call engineer. The developer currently guesses by counting consecutive failures, since both return HTTP 429 with `rate_limit_error`.

The Messages API supplies a field for this. When an organization has reached its usage tier's monthly spend cap, `error.details.error_code` is `enforced_spend_limit_reached`:

```json
{
  "type": "error",
  "error": {
    "type": "rate_limit_error",
    "message": "You have reached your API usage limits: your organization has crossed its monthly API usage threshold, set based on your organization's API tier. You will regain access on 2026-09-01 at 00:00 UTC.",
    "details": { "error_code": "enforced_spend_limit_reached" }
  },
  "request_id": "req_018EeWyXxfu5pfWkrYcMdjWG"
}
```

The bot checks that code, skips retries when it matches, and pages the engineer. The message opens with "You have reached your API usage limits" and gives the date and time access resumes, which the alert can quote.